When the Claude Messages API summarizes a long conversation on the server, the outcome comes back in the API response. These server-side results make a stateless round trip by way of that response. The behavior describes threshold compaction, the beta feature enabled with a `compact_20260112` edit, which condenses older context after input tokens reach the trigger value.